It is easy to assume that a feature offered on all Claude models also has the same zero data retention (ZDR) terms on all of them. For the Claude API feature that ties answers to passages in supplied documents, that assumption is wrong. Any model can produce those passage references, yet ZDR eligibility comes with restrictions for Covered Models. The model in use matters to the ZDR terms of citations, while it does not affect whether citations are available.